Relations between Cloudinary assets are created with the tool `create-asset-relations` and removed with `delete-asset-relations`. Folders are handled by a separate trio: `create-folder` to create one, `move-folder` to move one and `delete-folder` to delete one. Both groups are part of the Cloudinary Asset Management MCP Server, a server for managing images, videos and files that is listed in the Claude marketplace and can be added to Claude.